A notebook contributed to anthropics/claude-cookbooks should obtain its API key from an environment variable. The pattern given in the contributing guide imports `os` and reads the key with `api_key = os.environ.get("ANTHROPIC_API_KEY")`. On the contributor's own machine, setup consists of running `cp .env.example .env` and then adding a Claude API key to the new file. That file, `.env`, is where the Claude Cookbooks quick start has contributors put the key.